# Limits and Refusals: What Claude Code 2.1.299 Changed

Claude Code, Anthropic's agentic coding tool, moved two numeric limits in version 2.1.299, one upward and one downward.

| Limit | Earlier | In 2.1.299 |
|---|---|---|
| Published artifacts that a local session can watch at once | 10 | 25 |
| Nesting depth of values that workflow scripts hand back | 100,000 levels | 28,000 levels |

The 28,000-level limit applies to plugin hooks as well as workflow scripts. A value handed back that nests deeper is refused, and the resulting error states the limit.

Two other changes made the tool stricter about what it lets through.

The first concerns actions that a plugin hook is able to block. If the hook cannot be handed such an action, or cannot hand back its answer, the action is now refused rather than allowed to proceed. When the tool has already run, its result is withheld.

The second concerns HTTP redirects, which are no longer followed in these cases:

- requests to claude.ai's connector proxy;
- requests to Anthropic-hosted MCP servers;
- MCP requests in cloud and self-hosted runner sessions, for redirects from the session's MCP proxy.

A redirect made by a connector's own server is not affected by the change to the connector proxy and Anthropic-hosted servers.